What does an identity gain by moving up from `roles/claude.user` in Claude Models on Google Cloud (Anthropic managed)? It keeps all the workspace abilities it had, such as sending messages and managing files, and it picks up the permissions checked on the Anthropic organization. Those matter for routes whose effect spans the whole organization instead of one workspace, called organization-level routes. The predefined IAM role at this level is Claude Admin, `roles/claude.admin`.